By default, a self-hosted Claude Managed Agents server on the `gateway` provider presents a long-lived key to the model gateway as `Authorization: Bearer <key>`. A gateway that wants the key in another header, such as `x-api-key`, needs a `send_as` line. The key itself stays in an environment variable, and only that variable's name is written in the settings file. These lines belong in the `inference.credentials` block:

```yaml
supplier: env
env: { var: LLM_GATEWAY_KEY }
send_as: { header: x-api-key }
```